A developer who needs a new agent for a Claude Code plugin can either have its configuration generated from a description or write it by hand. The first route, AI-assisted generation, uses a prompt pattern that was extracted from Claude Code itself. The second, manual creation, is a sequence of steps that ends with a saved Markdown file. Both routes are set out in the plugin-dev toolkit's agent-development skill, found in the GitHub repository anthropics/claude-plugins-official.